A status line is a piece of interface text that names the tool a Claude agent is currently using. The application running the agent renders it, so it fills the wait from the application's side. It covers the same gap that the `display` field on the Claude API thinking configuration addresses by choosing what streams during thinking, and it serves as an alternative to relying on that field. This can be useful because the progress notes that `display` can stream are written only by some models.